**What does the audit-support skill in Anthropic's finance plugin actually do, and can I call it myself?**

It supports compliance with SOX Section 404 by supplying control testing methodology, sample selection approaches and documentation standards. The skill ships with the finance plugin in Anthropic's knowledge-work-plugins repository on GitHub. Its description names four occasions for use: generating testing workpapers, selecting audit samples, classifying control deficiencies, and preparing for an internal or external audit. On your second point, the frontmatter, which is the metadata block at the top of the skill file, marks it as not user-invocable:

```yaml
name: audit-support
user-invocable: false
```